**Q: Is it true that Freedom Forever's sales support agent started on a different framework before moving to Claude Agent SDK?**

Yes. Anthropic's case study reports that Freedom Forever, the residential solar installer, migrated its sales support agent from another framework to Claude Agent SDK, which is the company's primary agent framework for production workflows. The agent works as an inbound support line for over 10,000 sales representatives, who can reach it by call or by text. Representatives use it to understand their pipeline, navigate company processes and interact with internal systems. The migration was part of Freedom Forever's expansion of Claude's role beyond permit automation.